**I assumed that once we turn on Code Review in Claude Code, it can approve clean PRs for us and we skip the human sign-off. Is that how it works?**

No. Claude Code's Code Review does not approve pull requests (PRs). Its agents look for bugs and leave comments, but approval remains a human decision. Anthropic put it this way when announcing the feature on March 9, 2026: "It won't approve PRs — that's still a human call." The benefit Anthropic claims is coverage: the tool closes the gap so that human reviewers can actually cover what is shipping.